Before a system change is implemented, its request should be documented and approved, and the change should be tested outside production before it is promoted. Development stays separate from production. Emergency changes follow their own documented procedures, with approval given after implementation, and change review with post-implementation validation completes the set. Anthropic's audit-support skill for SOX 404 compliance, found in the finance plugin, files these five controls under change management, one of its categories of IT general controls (ITGCs).